"Confirm Integration Surface" is the first check in the Video SDK Web runbook of the Zoom plugin, a Claude plugin for planning, building and debugging Zoom integrations. It asks the developer to confirm that the integration is a Zoom Video SDK custom session flow for Web and not the Meeting SDK. It then asks for verification that session events, rather than meeting semantics, drive the UI and state. For wrapper platforms, the check adds a requirement for JS/native bridge synchronization checks.